Owen remembers reading an early draft about serving agent instruction folders over MCP (Model Context Protocol), and he has started coding a capability from memory. A reviewer tells him that the capability is not in the accepted design. The document is SEP-2640, the MCP Skills Extension (created 2026-04-23), and its appendix titled "Deferred Features" explains what happened. That appendix records features that appeared in earlier revisions and were removed before review concluded, such as archive distribution. They are not part of the extension, so Owen should not build them as if they were. Each entry is kept together with the objections that led to its removal. If Owen believes that a removed feature deserves to return, his proposal is meant to begin from those recorded objections instead of rediscovering them.